**Q: Is there a way to hide just certain fields of a JWT in a masked file, while sandboxed code keeps reading the others?**

Use `maskClaims` on the `mask` entry in Claude Code's `sandbox.credentials.files`. It is an array of strings naming at least one claim, and it works only together with `decode`, whose value is `"jwt"`. For each verified JSON Web Token in the file, Claude Code masks just the top-level payload claims you named and rebuilds the token around the altered payload. All other claims remain readable.

If none of the named claims is found, `onExtractNoMatch` controls what follows: `"warn"` (the default) leaves the real file readable, `"deny"` blocks it, and `"error"` stops sandbox setup. On macOS with filesystem isolation on, the entry is applied as `deny` first.